Someone building a meal-planning tool in C# declares a tidy `Recipe` record near the top of `Program.cs`, just above the line that creates the Claude API client. The build stops with error CS8803.

CS8803 means that top-level statements must precede type declarations. Top-level statements are code written directly in the file, as in a minimal Anthropic C# SDK program. A record defined above `var client = new AnthropicClient()` will not compile. The fix is to move every `record`, `class` and `struct` definition after the last top-level statement, at the end of the file:

```csharp
using System;
using Anthropic;
using Anthropic.Models.Messages;

var client = new AnthropicClient();
var recipe = new Recipe("lentil soup");

var message = await client.Messages.Create(new MessageCreateParams
{
    Model = "claude-opus-5-6",
    MaxTokens = 1024,
    Messages = [ new UserMessageParam { Content = "Suggest a side for " + recipe.Name } ],
});
Console.WriteLine(message);

record Recipe(string Name);
```